Among the test fixtures of the On-Call Kit, Anthropic's reference implementation for putting Claude in a team's incident channel, are invented incident threads. Their participants, timestamps and figures are fictional and should not be cited as real events. One such fixture in the anthropics/oncall-kit repository is INC-2005, stored at `test-fixtures/corpus/threads/INC-2005.md` and marked in its title with the label "FICTIONAL — test fixture".